Saving a chunk of Zoom Video SDK audio on Windows takes the PCM samples and their length, and describing its format takes the sample rate and channel count. In the Zoom plugin's Raw Audio Capture example, the channel count comes from `GetChannelNum()`, the rate from `GetSampleRate()`, the length from `GetBufferLen()` and the `char*` samples from `GetBuffer()`. All four are methods of `AudioRawData`, here reached through the pointer `data`:

```cpp
// Get audio properties
char* buffer = data->GetBuffer();
unsigned int length = data->GetBufferLen();
unsigned int sampleRate = data->GetSampleRate();
unsigned int channels = data->GetChannelNum();
```